**I'm putting together a slide deck and a coworker told me to borrow the colors from the Midnight Galaxy theme in Anthropic's theme-factory skill. How many colors are there, and could you give me the actual codes?**

There are four. Midnight Galaxy, a theme from the theme-factory skill in the anthropics/skills GitHub repository, gives each color a name and a hex code:

- Deep Purple: `#2b1e3e`
- Cosmic Blue: `#4a4e8f`
- Lavender: `#a490c2`
- Silver: `#e6e6fa`

That list is the whole palette in `skills/theme-factory/themes/midnight-galaxy.md`. The order runs from the dark base color, Deep Purple, to Silver, which the theme assigns to light highlights and text.